Keeping a practice's settings intact across upgrades of Anthropic's claude-for-legal IP Counsel Plugin (`ip-legal`) depends on editing the right file. Each upgrade overwrites the template `CLAUDE.md` bundled with the plugin. The copy that persists through updates, and that the plugin reads for user-specific configuration, is first written by the `/ip-legal:cold-start-interview` command and then maintained by hand. Its location is `~/.claude/plugins/config/claude-for-legal/ip-legal/CLAUDE.md`.